shopify-email-campaigns is a skill within Shopify Sales & CRO Skills - Automations.app, a plugin listed in the Claude marketplace. It drafts permission-based email campaigns, either promotional or aimed at repeat purchases, and tailors them to a specific Shopify product, collection or storefront URL. Its listed uses include launches, seasonal offers, segments, offers and copy.